Leaving the tier unspecified in a Claude Messages API request does not opt out of Priority Tier, the legacy prioritized tier for organizations with an existing commitment. The Python call below takes Priority Tier capacity when there is some and otherwise falls back to other capacity:

```python
client = anthropic.Anthropic()

message = client.messages.create(
    model="claude-opus-4-7",
    max_tokens=1024,
    messages=[{"role": "user", "content": "Hello, Claude!"}],
)
```

It behaves this way because the omitted `service_tier` parameter defaults to `"auto"`. Its second and only alternative value, `"standard_only"`, uses standard tier capacity alone.